A developer building a recipe-writing tool tracks which agent events have been rendered by storing each one's identifier in a set. Some items coming off the live connection have no identifier at all, so the duplicate check has nothing to compare.

On a Claude Managed Agents session stream, those items are live previews, and they carry no `id`. A loop that dedupes on event ID, such as the one used to merge history with the live stream after a reconnect, should step past them before touching the set. In the TypeScript SDK:

```ts
const stream = await client.beta.sessions.events.stream(session.id)

for await (const event of stream) {
  if (!('id' in event)) continue // live preview
  if (!seenEventIds.has(event.id)) {
    seenEventIds.add(event.id)
    handle(event)
  }
}
```

Here `seenEventIds` is a `Set<string>` and `handle` is the app's rendering function. Only events with an `id` reach either of them.